Dr. Marwan Sherri, Data Scientist at AES, highlighted speed and accuracy when explaining why the energy company chose Claude for its safety audits. "Claude is accurate and quick. We need this process to be 100 times faster than a human," he said. Anthropic's case study on AES, which quotes him, calls performance a critical factor in the company's decision to use Claude on Google Cloud.